Marek, a hobbyist, only wants his Linux bot to join a book club's video session and log arrivals. He wonders what to do about the dozens of other events the interface defines that he has no use for. The Zoom plugin's "Session Join Pattern" example for the Zoom Video SDK handles them under the comment "Minimal stubs for required callbacks". Its `BotDelegate` class overrides each remaining `IZoomVideoSDKDelegate` method with an empty body, written `override {}`:

```cpp
virtual void onHostAskUnmute() override {}
virtual void onVideoAlphaChannelStatusChanged(bool) override {}
virtual void onInviteByPhoneStatus(PhoneStatus, PhoneFailedReason) override {}
```

The example calls these callbacks required, so they are present even though they do nothing. The stubs cover sharing, live streaming, cloud recording, chat, the command channel, live transcription, phone invites, camera control, proxy, SSL certificate, multi-camera, network status and canvas subscription failures. Marek keeps them empty and writes real code only for the events he needs.